An internal status page for a warehouse chatbot shows which server the Java backend talks to when it calls Claude. The developer reads that address from the `AnthropicBackend` object in the Claude Java SDK. While upgrading to the SDK release for Claude API version `2026-10-21`, she finds the call she used is gone, and wonders whether to keep her own copy of the address in a field.

There is no need for a copy. The release removes `getBaseUrl()` on `AnthropicBackend`, and `baseUrl()` takes its place. The new method gives back the same value as the old one, so the status page displays what it displayed before. Only the method name changes:

```java
// Before
System.out.println(backend.getBaseUrl());

// After
System.out.println(backend.baseUrl());
```